Hana is a freelance web developer with a client project stored on a server that she rents and maintains. She has Claude Desktop open on the Code tab and cannot work out where to tell the app about her server.

What she wants is an SSH session, which runs Claude Code on a remote machine that the user manages. Anthropic's changelog gives these steps for starting one:

1. Open the environment selector under the prompt box.
2. Select "Add SSH connection". If it isn't visible right away, it may be under "Other machines".
3. Pick a folder on the remote machine.

For the last step Hana chooses the folder that contains the client project. Because Claude Code signs in and runs commands on the server as her, she should do this only with a machine that she trusts.